# Dashboard specification: three timers for a Claude support chat

This specification covers a support chat that streams responses from the Claude API with thinking enabled. The team plans to try different values of `display`, the field on the thinking configuration that sets what streams while the model thinks.

**Timer 1: time until the user first sees anything.** This is the headline panel for streaming and display changes. Streaming should move it first, since a person can start on the earliest visible output instead of waiting for the last of it.

**Timer 2: time to first text.** This panel records when the answer itself begins.

**Timer 3: time to finish.** This panel records when the response is complete.

Timers 2 and 3 sit beside timer 1 because a display setting can put something on screen earlier and still make the answer arrive later. A dashboard with only the headline panel would report that case as a pure win.

**Reading notes for the on-call engineer**

| Pattern | Likely explanation |
|---|---|
| A readable thinking summary is enabled, yet timer 1 does not improve | On some models the summary arrives only when thinking ends, so it fills none of the wait. Check the thinking documentation for the model in use. |
| Display is set to stream nothing readable, and timer 2 improves | That setting can start the final text sooner. The thinking was not shortened; it still ran in full. |
| Timer 1 improves while timer 2 gets worse | The setting shows something early but delays the answer. Decide which wait matters for this product. |

No display change ships on timers alone. Each one also needs a run of the quality eval.